Oskar, a product analyst, is trying Claude Desktop on one laptop with his company's Google Cloud project. He has set Inference provider to Vertex AI under Developer → Configure Third-Party Inference…, and now faces a form with several sign-in options. He is tempted to fill in more than one to be safe.

The Vertex AI credentials card in Claude Desktop takes exactly one credential source. For Claude Models on Google Cloud (Google managed), he completes it like this:

- **GCP project ID:** his Google Cloud project ID.
- **GCP region:** a region, which can be `global`.
- **GCP credentials file path:** the file produced by the command below.

```bash
gcloud auth application-default login
```

That command signs him in with Application Default Credentials, which are Google Cloud credentials. With the file path entered as his single source, he leaves the other credential sources empty.